**data-consolidate: running with no export files**

The data-consolidate skill in Claude for Manufacturing does not stall when the export folder is empty, missing, or there are no files at all. It asks for the date window once and runs connector-only, scoping the connector pull to that window. In an unattended run (Chain 3, triggered host-side) there is no one to ask, so it takes the production-day range from the `## Plant context` block. In both cases the skill says that the window was chosen rather than inherited from a file.